A marketing-copy generator lets users drag a creativity slider, which the app maps to the `temperature` parameter on requests to Claude Sonnet 4.6. The product manager asks the developer whether the generated copy is marked as AI-written, and whether the answer is the same for every slider position.

Anthropic's text watermark is the relevant feature. As announced on November 3, 2026, text generated by Claude Mythos 5, Claude Opus 4.7 and Claude Sonnet 4.6 carries it on supported platforms, which the Claude Help Center article "How Claude marks AI-generated content" lists.

Claude Sonnet 4.6 has an exception that affects this app. When a request sets `temperature`, `top_p` or `top_k` to a non-default value, the resulting text might not carry the watermark. Copy made with the slider moved off the default falls in that group; leaving all three parameters at their defaults avoids the exception.